Priya runs a small support team and wants Claude Code to do two side jobs without cluttering her main conversation: tag an incoming bug report with a category, and write a short recap of the session she has been working in. A Claude Code mod can do both by sending its own requests to a model through the mods API, the `$` object that every hook receives as its first argument.

For the tagging job, `$.model.complete` fits, because it sends the mod's prompt on its own. For the recap, `$.model.fork({ prompt })` fits, because it sends the current conversation with the mod's prompt added at the end. These calls are meant for small jobs such as classifying or summarizing text. The choice depends on whether the model needs to see the conversation or only the text that the mod supplies.